A platform engineer expected a new Claude request to reuse the cached prompt from an earlier one, yet it didn't. She has been comparing the two request bodies by eye in a diff tool and cannot spot the change that matters.

The `diagnostics` parameter can report the cause. It is an optional parameter, of type `DiagnosticsParam` or `null`, available in the `params` of a Message Batches API request (`POST /v1/messages/batches`), and it provides request-level diagnostics.

She supplies `previous_message_id` inside `diagnostics`, pointing to the prior request that she wants to compare against. The response then includes `diagnostics.cache_miss_reason`, which explains any prompt-cache divergence from that prior request. She reads that field in the response and adjusts the part of her prompt that it points to.